# Six mistaken beliefs about server-side fallback

Server-side fallback is a beta on the Claude API and on Claude Models on Google Cloud (Anthropic managed). It uses the `fallbacks` field of `beta/messages/create` with the header `server-side-fallback-2026-07-01`. Each belief below is wrong.

**"Sending the header is enough."** The header changes nothing until the request also contains `fallbacks`.

**"Any failure moves the request to the next model."** A refusal from a safety classifier is the sole trigger.

**"A list always runs to its end."** Some refusal categories are excluded from server-side fallback. When the requested model or a listed model refuses with one, the API returns that refusal and leaves the remaining entries untried.

**"My tools' model calls are protected as well."** The field applies to the one request that carries it. If a tool of yours calls a model, that call doesn't inherit the setting.

**"It stacks with every other mechanism."** Batch processing and token counting don't accept `fallbacks`. To count tokens, use each model's ID. A fallback credit token isn't accepted alongside the field either, even though a refusal can still hand one back. Pairing it with client-side fallback makes the SDK raise an error, and the remedy is a client without middleware.

**"A fallback model continues a resumed message from where the text stopped."** With Resumable Messages, the fallback model starts the interrupted text again. When the request resumes after `max_tokens` or the server timeout, no fallback runs, so code that resumes such messages needs its own handling for a refusal.